The Tools tab in version 2 of the MCP Inspector lists the tools of the connected MCP (Model Context Protocol) server without a "List Tools" button. Version 1 worked differently: a developer had to click "List Tools" to see all the tools the server provides. The inspector is the Python MCP SDK's browser-based testing tool, and `mcp dev` now starts version 2.